**Q: A colleague told me lawyers are the heaviest users of Claude Cowork among office professions. That surprised me. Is there anything behind it?**

A: Your colleague is close to what Anthropic reported. According to Anthropic's article "Claude for the legal industry," legal professionals became the most engaged Claude Cowork users of any knowledge-work function in the months after Anthropic released its first legal plugin. The measure is engagement, and the claim is Anthropic's own, covering the period between that first plugin and the article. Anthropic said it was building on that response with a much larger set of tools: 20+ new MCP connectors to legal software and 12 new practice-area plugins.